The automated tests for an event-planning assistant on Claude Haiku 5.5 should go red whenever the code accidentally rewrites conversation history. So far the developer has been hashing old messages by hand and comparing them between turns.

The Claude API can raise the alarm itself. Claude Haiku 5.5 runs the prefix check, which fails a thinking block if `system`, `tools`, or an earlier message changed after Claude produced it. By default this model might answer such a request with a 400 error or with no error at all. Setting `thinking.block_binding.prefix_mismatch_behavior` to `"error"` removes that uncertainty: the API rejects the request with a 400 error that names the first invalid block. The setting needs the beta header `thinking-binding-controls-2026-08-01`.

```python
thinking = {
    "type": "adaptive",
    "block_binding": {"prefix_mismatch_behavior": "error"},
}
```

This Python SDK `thinking` value must go on every request, since the setting acts only on the request that carries it.